**`Cache-Control: no-cache` on the Claude Code settings fetch**

`Cache-Control: no-cache` is an HTTP header that Claude Code includes when it fetches server-managed settings, the organization configuration available to Claude for Teams and Claude for Enterprise customers and delivered from Anthropic's servers. Its purpose is to stop intermediate HTTP proxies from serving a stale response in place of the current settings.